Deciding how much Claude may do with a user's money is left to that user when Claude is connected to Versine. The choice is made through fine-grained permissions, which the user sets in the Versine app's settings. Versine is the Claude marketplace plugin for sending, requesting and splitting money with friends.